**Timeline: from proposed edit to an unattended pass**

This is the start of round 5 in a `/claude-api hillclimb` session, the loop that edits a Claude-powered app and re-scores it on a fixed eval. The app summarizes meeting notes, and the artifact under iteration is a skill file.

**14:00.** A change is proposed. Two of its sentences only restate what the model does by default, and one says "be careful." All three come out in the de-fluff pass, which happens before applying in every round so that harmless-looking filler does not build up across the history.

**14:05.** The loop has been working on a temporary copy, but `v5/change.patch` is diffed from the original skill file at its real path in the repository, not from anything under `.claude/hillclimb/`. Clicking the v5 row in the full viewer's Summary will open the diff drawer on hunks the team can apply as they stand.

**14:08.** The complete edited file is copied to `v5/skill.md`. Anyone who later wants to see what round 5 ran with can read that snapshot without replaying earlier patches.

**14:10.** The patch is checked against `harness_paths` in `_state.json`. No listed path is touched. Had one been, the next run would stop for `--approve-harness`, and the user would need to see the diff and give an OK, which rules out leaving the round unattended.

**14:12.** Nobody will watch this pass, so one canary case runs first. Its error and latency profile matches the baseline's. A degraded profile would have meant holding the round; the check costs at most one case, against a pass that spends all of them.

**14:15.** The full pass starts.